**Q: My supplier emails me "your invoice is ready in the portal." I assume the ap-processor skill in Anthropic's Small Business plugin can book that email as the bill?**

It can't. The skill's intake reference says a vendor portal notification email gives you a link, not a document, and the email alone is not a bill. The skill tells Claude to ask you to download the invoice or forward the PDF.

Ordinary invoice emails are a different case. A mail AP (accounts payable) label, folder or `bills@` alias typically provides a PDF attachment along with context about the sender. The catch the reference flags there is that some vendors put the invoice in the message body and attach nothing.